A cloud administrator at an online bookshop, Grace, keeps an inventory of which AWS roles her systems use, and she wants to add the role behind one Claude Managed Agents agent. The `anthropic_beta_agent` data source in the Anthropic Terraform provider (public beta) has an `execution_identity` attribute, the execution principal for the agent's runs, with two nested attributes. One is `aws_role`, whose `role_arn` String is the IAM role's ARN. The other is `service_account`, which has no fields of its own.

```hcl
data "anthropic_beta_agent" "catalog" {
  agent_id = var.agent_id
}

output "role_arn" {
  value = data.anthropic_beta_agent.catalog.execution_identity.aws_role.role_arn
}
```

The ARN Grace needs sits under `aws_role`; there is nothing to read inside `service_account`.